Git hooks stored in a repository's `.git/hooks`, or in a directory chosen by `~/.gitconfig`, don't fire when git runs from a `checkout` or `post-session` script on a Claude Code self-hosted runner at v2.1.280 or later. Two routes enable your own: a `GIT_CONFIG_KEY_n`/`GIT_CONFIG_VALUE_n` pair exported in the runner's environment, or the system git configuration, provided that the file, the named directory and its hook files are all unwritable by the runner's user. A startup `[runner:warn]` line explains any rejected value. The setting involved is `core.hooksPath`, which otherwise stays `/dev/null`. Self-hosted environments are in public beta for Team and Enterprise plans.